**Q: Claude wrote me a Claude Code mod and I asked for a tweak. Now there's a line in the transcript, beginning with the mod's name, saying the change didn't load. Claude already knows about that, doesn't it?**

Don't count on it. Copy that transcript line, paste it into your next message so that Claude sees it, and ask for a fix.

You asked for the tweak the right way: to adjust a mod that Claude wrote, you tell Claude what to change. With hot reloading turned on, the mod reloads after each turn that changes its code. Creating mods this way needs Claude Code v2.1.287 or later.